GC AI, the in-house legal platform whose primary model is Claude Sonnet, found the strongest differences in contract analysis and clause interpretation when it evaluated leading models. Co-founder and CEO Cecilia Ziniti described the result: "When identifying nuanced obligations or deviations from standard terms in agreements, Claude was more consistent in both spotting the issue and clearly explaining the reasoning behind it."